**Which cma-dispatcher mode needs create on `secrets` and delete on `sandboxes`**

Building a Sandbox from a template and writing its nonce Secret takes three grants: get on `sandboxtemplates`, create on `secrets`, and create, get, list, watch, patch and delete on `sandboxes`. Anthropic's `cma-dispatcher`, which runs CMA sessions in Kubernetes sandbox pods, needs these instead of the permissions it uses with SandboxClaims whenever it creates Sandboxes without a claim. That mode is the direct path, chosen with `-claim-mode direct`.